**Q: SSO to Claude for Government succeeds, but then people get told they haven't been added to an organization. Do I have to create every account by hand?**

That message points to routing rules. When single sign-on works but users are told they haven't been added to an organization, a routing rule must cover them, so make sure one does. The Readiness page is also worth a look.

Claude for Government user accounts are created in one of two ways. With a routing rule, the account is created at each person's first sign-in. With SCIM, accounts are created ahead of time, before the person signs in.